**Wording of an example brevity prompt for Claude Opus 5**

Anthropic's example conciseness instruction for Claude Opus 5 is meant for a user-facing multi-turn product, where the model's default responses run longer than those of prior Opus models. It reads:

```text
Keep responses focused, brief, and concise. Keep disclaimers and caveats short, and spend most of the response on the main answer. When asked to explain something, give a high-level summary unless an in-depth explanation is specifically requested.
```

Its three sentences cover overall brevity, the balance between caveats and the main answer, and the default depth of explanations.